**What the Jobber plugin covers, and how changes are handled**

The Jobber plugin, according to its Claude marketplace listing, lets users get answers and take action across six areas of a Jobber account: clients, quotes, jobs, invoices, payments, and schedule. On actions that alter something in the account, the listing is explicit about the order of steps: "Review and approve changes before they're made." The user's approval therefore comes first, and the change follows it.